Admin API key management reached the Anthropic TypeScript SDK in version 1.21.0 (2026-12-14). That release added listing, reading, updating and deleting Admin API keys, let the API key list be filtered by type and by principal, and added `key_type`. Deletion was later withdrawn: version 1.24.0, dated 2026-12-21, removed the endpoint that deletes Admin API keys.